**What is the LegalZoom connector in the Claude marketplace actually for?**

It is a connector, added to Claude from the marketplace, that pairs automated document review with access to lawyers. The listing's tagline is "Attorney guidance & tools for business & personal needs," so it is aimed at both company matters and an individual's own legal questions. The listing sums up the idea as "AI-powered document review meets attorney guidance." In practice that means two halves: AI review of a legal document, and guidance from an attorney when the matter calls for one. The listing says LegalZoom helps users get the right support "quickly and securely."